A brewery's developer writes a small helper that predicts Claude's behavior in any Slack channel using one rule: the most specific value replaces everything above it. The prediction is wrong for the packaging channel, whose instructions turn out to include the workspace's too.

Claude Tag (Claude as a teammate in Slack) keeps settings at three levels. The organization's Slack defaults live in claude.ai, each workspace inherits from those defaults, and each channel inherits from its workspace. No single rule covers them all, because every setting has its own inheritance rule.

Instructions accumulate: a channel's instructions add to its workspace's. The on/off setting behaves differently, and a channel can turn Claude on while its workspace keeps Claude off. Code built on the Claude Tag API (beta, Claude Enterprise only) has to treat each setting separately.